**Answer timing in async tools sessions**

Async tools in Claude Managed Agents (beta) come with a timing rule for clients: reply to each tool call as soon as its answer is ready, and never delay in the hope that more calls will appear. The server can hold back a call until other calls have been answered. A client that keeps its `user.custom_tool_result` or `user.tool_confirmation` events in reserve may therefore be waiting for a call that depends on the very answers it is withholding.